**Q: Before I link anything: does Anthropic train on my finance chats, and where does my bank data end up?**

It depends on where the chat happens. Conversations with Claude in the Personal Finance hub aren't used to train Anthropic's models. Anything you share with Claude outside the hub falls under your privacy settings instead.

The financial data itself shows up in the conversation and remains in your chat history until you delete that chat, subject to Anthropic's data retention practices. Two other parties are involved: the service providers that host Claude for Anthropic also handle bank data, and Plaid, the network connecting Claude to your bank, handles it under its own terms and privacy policy. Personal Finance is in beta for US users on Pro, Max, and Ultra plans.